A restaurant group runs menu writing and review replies as separate projects on Claude Platform, but its Rust backend holds one key that isn't limited to either. Each call has to say which project it belongs to.

For a key that isn't scoped to one workspace, Anthropic's Rust SDK (in beta) offers two ways to name the workspace. Set it on each request's params, or set it once as a default header on the client:

```rust
// per request
let params = params.workspace_id("wrkspc_...");

// for the whole client
let client = anthropic::ClientBuilder::from_env()
    .default_header("anthropic-workspace-id", id)
    .build()?;
```

The per-request setter suits a backend that alternates between workspaces. The header suits a client that always works in one. The Admin API refuses the `anthropic-workspace-id` header, so don't use a client built with it for Admin API calls.